A developer of a literature-review agent is letting the API condense long research sessions and wonders whether she must write the summarizing prompt herself so the agent remembers what to do next.

With threshold compaction, the beta Claude Messages API feature enabled by a `compact_20260112` edit (header `compact-2026-01-12`), a default prompt is already supplied. Its wording differs from model to model, but every default tells Claude to put a summary inside `<summary></summary>` tags containing what is needed to carry on the task in a future context window. One of the defaults says, in part: "Write down anything that would be helpful, including the state, next steps, learnings etc."

That matches what a research agent needs for continuity. To use the model's default, she leaves the edit's `instructions` parameter unset.